**Configuration files shared by Claude Desktop and the Claude Code CLI**

In local sessions, the Claude Desktop Code tab and the Claude Code CLI read the same configuration files:

- `CLAUDE.md` and `CLAUDE.local.md` in the project
- MCP servers configured in `~/.claude.json` or `.mcp.json`
- Hooks and skills defined in settings
- Settings in `~/.claude.json` and `~/.claude/settings.json`

Permission rules, allowed tools, and other settings in `settings.json` apply to Desktop sessions. Some keys behave differently in the Code tab.